An uncoloured, unbolded change is what a reader sees when a new variant (version) of a Claude app moves a score by an amount that does not clear noise. On a results page written in addition to `report.html` during an eval hillclimb, highlighting is kept for changes that do clear it. The page also states the uncertainty directly next to the affected score, as an interval or as the words "within noise".